`settingSources` is the TypeScript Agent SDK option that controls which filesystem settings are loaded. It takes an array of `SettingSource` values and, when omitted, follows the CLI defaults, meaning all sources load. An empty array, `[]`, disables user, project and local settings. Two kinds of managed configuration sit outside that switch. Endpoint-managed policy loads regardless of the value, and server-managed settings are fetched when the session authenticates with an organization credential on an eligible configuration.

```typescript
import { query } from "@anthropic-ai/claude-agent-sdk";

const result = query({
  prompt: "Summarize the repository",
  options: { settingSources: [] },
});
```